An invoice-processing service in PHP already traces its own work with OpenTelemetry. When an invoice is slow, the developer lines up timestamps by hand to guess which Claude request belonged to which invoice. She wants Claude's part to appear within the trace she already has.

The fix is to call the Anthropic PHP SDK from inside one of her own spans, a span being the record of one traced operation. The result nests three levels: her span contains the SDK span, and the SDK span contains the Claude API span.

```php
$span = $tracer->spanBuilder('process_invoice')->startSpan();
$scope = $span->activate();

try {
    $message = $client->messages->create(
        maxTokens: 1024,
        messages: [['role' => 'user', 'content' => 'Summarize this invoice']],
        model: 'claude-opus-5-6',
    );
} finally {
    $scope->detach();
    $span->end();
}
```

The `$tracer` comes from `Globals::tracerProvider()->getTracer('my-service')`, using `OpenTelemetry\API\Globals`.